**Q: Do I point the Bedrock finetuning job at the training file on my laptop, or does it have to live somewhere else?**

It goes on Amazon S3. The August 2024 Claude Cookbook tutorial on finetuning Claude 3 Haiku on Amazon Bedrock says the training dataset should be available on S3, and it uploads its sample file to a bucket that you control. In Python, it creates a `boto3` S3 client and calls `upload_file` with the local path, the bucket name and the destination path:

```python
import boto3

dataset_path = "datasets/json_mode_dataset.jsonl"
bucket_name = "YOUR_BUCKET_NAME"
s3_path = "json_mode_dataset.jsonl"

s3 = boto3.client("s3")
s3.upload_file(dataset_path, bucket_name, s3_path)
```

Replace `YOUR_BUCKET_NAME` with your own bucket. The finetuning job then refers to the file by its S3 URI, `f"s3://{bucket_name}/{s3_path}"`.